The owner of an online bicycle shop has months of saved conversations between herself and the Claude agent that helps her manage stock. She asks whether that pile of old records can be turned into something organized that the agent can draw on later.

According to the description of the Code with Claude workshop "Agents that remember", Dreaming does this job. The description says participants use Dreaming "to batch-consolidate past transcripts into structured recall." Transcripts are the records of an agent's earlier sessions. Dreaming consolidates them as a batch, and what comes out is structured recall.

In the 45-minute workshop, Dreaming is the second step: participants first wire persistent memory onto a Claude agent and then run the consolidation. The description's stated reason for the work is that an agent loses everything it learned every time a session is closed.